After reading an intake summary for a new bracket job, Sam, a production planner, asks for a rough figure for machine hours so he can pencil in the schedule. None appears in the summary.

The omission is deliberate. The customer-inquiry-intake skill in the Claude for Manufacturing plugin stops at three outputs: the registers of missing and ambiguous requirements, the questions for the customer, and the bid/no-bid recommendation. It cites the actual-cost evidence behind its score (work order, date, outcome) and nothing more. It produces no machine hours, no setup or cycle times, no per-operation work content, no comparables analysis and no costing.

Those belong to the plugin's `quote-build` skill, after the later checkpoint called Gate 3. An hours figure written at intake would be a second, unlabelled estimate of the same job, and the quote would have to pick between them.